A grant writer wants to claim that her lab's newly designed proteins are validated, pointing to benchmark tables that ship with the design tool the lab used.

Those tables do not support that claim. Binder Gauntlet, a skill for designing de novo miniprotein binders in Anthropic's anthropics/life-sciences repository, includes two back-tests in `backtests.md`: one runs known binders and non-binders through the scoring screen, and the other gives a reference panel for developability. Both were computed on the public PD-L1 sample target with open tools and no design session in the loop. The page asks readers to take them "as a description of the instrument and a yardstick, not as evidence about any panel." She can cite them to describe how the screen behaved on public proteins against PD-L1, but they say nothing about whether her lab's designs work.